An assistant on the Claude API may be judged by how soon its first words appear. If its replies would begin with a long stretch of thinking, one lever can reduce that time to first visible output, possibly at some cost in quality. Where replies don't open with a long think, the lever doesn't help. It is turning off only up-front thinking, a setting that not every Claude model accepts.